**Design note: repeated blocks in a non-interactive Claude Code run**

*Context.* A job runs Claude Code non-interactively with `-p` in auto mode, the permission mode where a classifier model reviews actions. The run has no permission host. The question is what happens when the classifier blocks many actions.

*Thresholds.* Auto mode has two repeated-block thresholds, 3 blocks in a row and 20 blocks total. They can't be raised or lowered, so the design can't rely on tuning them. Ordinarily, reaching one pauses auto mode and brings back prompting, and the count of 20 resets when Claude Code asks for approval at that point.

*Behavior in this job.* A `-p` run without a permission host doesn't stop at a threshold, and Claude keeps working past it. From then on, a blocked action from the main conversation runs only if a `PermissionRequest` hook allows it. Without such a hook approving the action, it stays blocked.

*Ending the turn.* With the `permissions.denyInsteadOfPrompting` setting on, the turn ends after 20 consecutive blocked or refused calls. That limit counts consecutive calls, which distinguishes it from the threshold of 20 blocks total.

*Reducing blocks at their cause.* A job that is blocked repeatedly is usually one where the classifier is missing context about the infrastructure it touches. The plan is to have an administrator configure trusted infrastructure, and to report false positives with `/feedback`.